Federation profile files, which the Anthropic Terraform provider uses for Workload Identity Federation on the Claude API, name four items: a federation rule, a service account, an organization, and the file that holds the workload's identity token. One more setting, `workspace_id`, comes into play when the rule covers all workspaces or more than one. In that case it names the workspace to use.